A Ruby developer who wants to define a model, system prompt and tools once, then reuse them across many Claude Managed Agents sessions, stores them on an agent. What comes back carries `id` and `version`, the values a session later refers to. Two Ruby details matter: the model name is a Symbol such as `:"claude-opus-5-6"`, and the prompt keyword is spelled `system_:`. The beta call that does this is `client.beta.agents.create`.

```ruby
require "anthropic"

client = Anthropic::Client.new
agent = client.beta.agents.create(
  name: "Coding Assistant",
  model: :"claude-opus-5-6",
  system_: "You are a helpful coding assistant.",
  tools: [{
    type: "agent_toolset_20260401",
    default_config: {permission_policy: {type: "auto"}},
    configs: [
      {name: "web_fetch", enabled: false},
      {name: "web_search", enabled: false}
    ]
  }]
)
puts agent.id
puts agent.version
```